**Model comparison: ten requests that share a 100,000-token cached prefix**

Suppose ten Claude Messages API requests begin with the same 100,000 tokens and arrive close enough together that the 5-minute prompt cache never lapses. The first request pays for a cache write, which stores the prefix, and the other nine pay for cache hits, which reuse it. Rates are per million tokens, and the totals count only the shared prefix.

| Model | Base input | 5m write | 1h write | Hit | Ten uncached | One 5m write + nine hits |
|---|---|---|---|---|---|---|
| Claude Fable 5.2 | $8 | $10 | $16 | $0.20 | $8.00 | $1.18 |
| Claude Opus 5 | $5 | $6.25 | $10 | $0.50 | $5.00 | $1.075 |
| Claude Opus 5.6 | $4 | $5 | $8 | $0.20 | $4.00 | $0.68 |
| Claude Sonnet 5.6 | $2 | $2.50 | $4 | $0.10 | $2.00 | $0.34 |
| Claude Haiku 4.5 | $1 | $1.25 | $2 | $0.10 | $1.00 | $0.215 |

Claude Mythos 5.2, which has limited availability, shares the Claude Fable 5.2 rates.

The write columns follow one rule in every row: 1.25 times base input for the 5-minute duration and double base input for the 1-hour duration. A prefix that is written and never read therefore costs more than it would have uncached.

The hit column has no single rule. Claude Fable 5.2 charges 0.025x base input, Claude Opus 5.6 and Claude Sonnet 5.6 charge 0.05x, and Claude Opus 5 and Claude Haiku 4.5 charge the standard 0.1x. As a result, Claude Fable 5.2 and Claude Opus 5.6 have an identical $0.20 hit price although the former's base input costs twice as much.

Output is billed separately; on Claude Opus 5.6 it is $20 per million tokens.